**`budget.limit.max_list_cost.currency` in `anthropic_beta_deployments`**

`budget.limit.max_list_cost.currency` names the currency of a Claude Managed Agents deployment's per-session spend ceiling, as reported by the `anthropic_beta_deployments` data source in the Anthropic Terraform provider. It is a string holding an uppercase ISO-4217 currency code. `USD` is the only currency currently supported. The accepted set is closed and grows only when a new currency is priced.

```hcl
data "anthropic_beta_deployments" "all" {}

output "currencies" {
  value = [
    for d in data.anthropic_beta_deployments.all.items :
    d.budget.limit.max_list_cost.currency if d.budget != null
  ]
}
```